**Preflight checklist wanted.** Before I turn on memory stores for Claude Managed Agents in a self-hosted sandbox, what must be true?

**Answer:** Four things, for this beta feature of the Claude API:

1. **A worker that mounts memory stores.** The worker downloads each store into the sandbox and syncs changes back. Use `ant` CLI 1.33.0 or later, or `EnvironmentWorker` from the Python, TypeScript, or Go SDK.
2. **A POSIX filesystem.** Windows hosts are not supported, and Anthropic recommends a case-sensitive filesystem.
3. **A writable `/mnt/memory` directory.** The worker's user must be able to write to it. macOS needs its own preparation, since its root volume is read-only.
4. **The work item's secret.** This one applies if your own code launches the worker, in which case you forward that secret to it.